To give a user a visual dashboard the first time tasks come up, Claude is directed to look for `dashboard.html` in the current working directory and, only when it isn't there, to copy it over from `${CLAUDE_PLUGIN_ROOT}/skills/dashboard.html`. Afterwards Claude lets the user know that the dashboard was added and that the complete system is set up with this command:

```
/productivity:start
```

This first-run procedure is defined in the task-management skill of the productivity plugin, in Anthropic's anthropics/knowledge-work-plugins repository.